**The former `Doctor` context in Claude Code**

`Doctor` was a keybinding context in Claude Code before v2.1.205. A context names the place where the shortcuts in a block of `~/.claude/keybindings.json` apply, and this one existed for the `/doctor` diagnostics screen. It came with an action named `doctor:fix`, which also existed only before that version.